`lucid-audit-artifacts` is a skill in the Lucid plugin for Claude. According to the plugin's marketplace listing, it creates evidence-based Lucid diagrams, along with supporting views, in response to an audit or compliance documentation request. The subjects that it covers include scope boundaries, protected-data flows, network topology, controls and ownership. It is one of six skills that come with the plugin.